**`clear_at: "next_user_message"`**

Set on a mid-conversation `role: "system"` message, `clear_at: "next_user_message"` makes that message turn-scoped: it renders for the current turn only. Afterward it remains in the conversation history and costs no tokens. The option entered beta on September 1, 2026 and requires the `mid-conversation-system-clear-at-2026-08-21` header. It fits reminders sent on each turn, since they don't pile up, and neither the prompt cache nor later thinking blocks are invalidated by them.